**Tool calls spread over several responses of one turn**

An IT help-desk agent resets accounts and opens tickets through functions that run on the company's servers. On long requests, Claude's turn pauses, gets resumed, and finally asks for tools. The engineer's code overwrites the stored reply each time and looks for tool calls only in the newest one.

That approach can lose work under Resumable Messages, a Claude Platform beta (header `resumption-2026-10-08`) in which one turn can consist of several responses. When a response has no `available` token in `stop_details.resumption` and its `stop_reason` is `tool_use`, the client takes two steps:

1. It adds this response's `content` to the turn's `assistant` message.
2. It handles the client tools, which here are the help-desk functions, and takes into account that earlier responses of the turn can have tool calls too.

An account reset requested before the pause is then not overlooked.